**`reuse` goes on every matching rule**

The `reuse` key in a Claude Approvals policy file, `.claude/approvals.yml`, is set per rule and says which approvals and classifier answers keep counting after a push changes the diff. A file can match more than one rule, since each rule names files through its own `paths` list. Before relying on `reuse`, find every rule that matches the changed files and write the key on each one.

```yaml
# repeat on each rule that matches the files
    reuse:
      seats: "claude/diff <= same_intent"
```